Mei inherited a set of Claude Managed Agents deployments at an accounting practice and cannot tell which ones run on their own on a timetable and which run only when someone starts them.

Each entry in `items` of the `anthropic_beta_deployments` data source, part of the Anthropic Terraform provider, has a read-only `schedule` attribute. It describes a recurring cron schedule. Its presence enables scheduled execution, and null means the deployment is manual-only. The cron variant also includes computed timestamps for the next fire times and the last run, so Mei can see when a scheduled deployment will fire next and when it last ran.

```hcl
data "anthropic_beta_deployments" "all" {}

output "manual_only" {
  value = [for d in data.anthropic_beta_deployments.all.items : d.name if d.schedule == null]
}
```

Any listed deployment missing from that output has a schedule.